**Q: If the companies in the Agent SDK workshop's guided demo are all made up, isn't the fact-checker just for show? What could it possibly verify?**

It has real cross-references to check, because the fictional data is interlinked. In `01-guided-demo` of Anthropic's `anthropics/agent-sdk-workshop` repository, the files in `mock_data/*.json` connect across companies. For example, the departing CPO of Ironvane Freight Systems, the supply chain software company with a recent leadership change, shows up in the hiring news of Tinplate Merchant Systems, the mid-market fintech. Links like that give the fact-checker something to verify.

The fact-checker is a sub-agent, a specialist that the main Python agent delegates to. Delegation arrives at Stage 2, when you turn on `ENABLE_SUBAGENTS` in `config.py`.